**Q: List my own cloud recordings via the Zoom plugin's MCP server. Tool and params?**

The tool is `recordings_list` on the main Zoom MCP server, with the verified scope `cloud_recording:read:list_user_recordings`. The Zoom plugin's tool reference lists `userId` as the only required parameter and notes that user OAuth commonly accepts `me` for it.

```json
{
  "userId": "me",
  "trash": true,
  "page_size": 30
}
```

The rest are optional. `from` and `to` set start and end dates, and the integer `meeting_id` filters by meeting number. The boolean `trash` includes trashed recordings, `trash_type` is a trash filter category, and `mc` is an additional filter flag from the live schema. For paging, `page_size` defaults to `30` with a maximum of `300`, and `next_page_token` carries the pagination token.